**Does the SonarQube plugin look for secrets only in the code Claude writes?**

SonarSource describes scanning on the input side. According to SonarSource, the SonarQube plugin in the Claude plugin marketplace automatically scans every file Claude reads and every prompt you enter, checking them against 450+ secrets patterns. The scan happens before the content reaches the LLM context window, which is the text the language model receives and works from. SonarSource's stated goal is to prevent secrets from ever leaking to the model. Both routes into the model are named: files that Claude opens while working, and text that you type as a prompt. SonarSource says both are scanned automatically.